Debugging a failing test with Claude involves altering the code and then executing something like `pytest && coverage report` to see the result. Two Claude API tools divide that work. The change to the file goes through the text editor tool, which views and modifies text files. The request for the command goes through the bash tool, whose shell session the developer's application runs.